A customer asks a phone carrier's assistant to put a handset in his cart in a particular color and storage size. That version is in the catalog but has sold out. The backend engineer has to decide what her code should do.

In Anthropic's commerce-agents repository, when `add_to_cart` names a variant that exists but cannot be bought, the backend raises `Unavailable`. Its message contains ids only: what is out, and which sibling variants (other option combinations of the same product) are in stock. The executor relays that message and nothing is written to the cart. The retail, travel and telecom examples work this way. She should keep this case apart from things the store does not sell at all, which are handled with `NotOffered` and the `enable_*` switches.